**My custom tool wraps an MCP call, so `mcp__lookup` seemed like the obvious name. Any reason not to use it in Claude Managed Agents?**

The request will fail with a 400 error. In Claude Managed Agents (beta), the name of a new custom tool has three restrictions:

- It can't start with `mcp__`.
- It can't start with `ant__`.
- It can't match a built-in agent tool's name: `bash`, `read`, `write`, `edit`, `glob`, `grep`, `web_fetch` or `web_search`.

So `mcp__lookup`, `ant__lookup` and `grep` are all rejected as new custom tool names. A name prefixed with the resource that the tool touches, such as `db_query` or `storage_read`, follows the rule and tells Claude what the tool acts on.